# Task budgets in Claude Platform: what they are and where they live

A task budget tells Claude how many tokens it has for a full agentic loop, meaning the run of thinking, tool calls, tool results and output that leads up to the next human response. The feature is in beta, works only on select models, and is reached only through the Messages API.

Two things go into a request that uses it. The first is a `task_budget` object placed inside `output_config`, so the full path is `output_config.task_budget`. The second is the beta header `task-budgets-2026-03-13`, which is required. Beta headers are how developers get access to experimental features and new model capabilities before those become part of the standard Claude API.

The budget is advisory. Claude gets a running countdown to pace its work against, but the API does not stop Claude when the count runs out. The enforced limit on generated tokens is `max_tokens`, which applies to each request.

Beta access through the Messages API covers the Claude API, Claude Platform on AWS, Claude Models on Google Cloud in its Anthropic managed and Google managed forms, and Microsoft Foundry, whether hosted on Anthropic or hosted on Azure. Each platform has its own list of supported models, so a model that accepts a task budget on one platform is not necessarily listed on another.